While reviewing a teammate's pull request, Tomasz, a mobile lead at a travel company, wants to confirm which callbacks the embedded support chat can make into the Android app and what form the data takes. The Android JS bridge pattern in the Zoom plugin, part of Anthropic's knowledge-work-plugins repository, gives him a reference. The object assigned to `window.zoomCampaignSdk.native` defines two handlers, and each has a `handle` function:

```javascript
window.zoomCampaignSdk.native = {
    exitHandler: { handle: function() { AndroidExit.handleExit(); } },
    commonHandler: { handle: function(e) { AndroidCommon.handleCommon(JSON.stringify(e)); } }
};
```

`exitHandler` takes no argument and calls `AndroidExit.handleExit()`. `commonHandler` receives an event `e` and calls `AndroidCommon.handleCommon(JSON.stringify(e))`, so the Android side gets the event as a JSON string rather than as a JavaScript object. In the pattern, this assignment runs after the `zoomCampaignSdk:ready` window event and only when `window.zoomCampaignSdk` exists.